Whether the scanned repository had uncommitted work is something a Claude Security plugin report mentions in only two cases. If the working tree held uncommitted changes or untracked files, the report states that much and stops, since the scan does not record which files they were. If the tree's state could not be determined, the report says so. Otherwise it stays silent on the matter. The Security Lead agent picks among these cases from `revision.dirty` in the run directory's `scan-meta.json`, where the first two correspond to `true` and `null`.